Identifying a customer's intent automatically, clarifying a complex need through dialogue, and matching a business's unique voice, policies and workflows are handled by real-time response analysis, multi-turn disambiguation and customizable prompt templates, respectively. Anthropic's case study groups these three as shared capabilities, covering both agents and end-customers, in Amazon Q in Connect, the assistant Amazon Connect runs on Claude.